`"timeout_error"` in `result.error.type` tells a Claude Managed Agents (beta) client that a dynamic workflow run, a many-piece job started by the agent, lasted beyond its lifetime. By default that lifetime is 24 hours. The agent is able to give a run a shorter one, while client code has no way to set it. Time spent paused might still count, so a run that stays paused can end with this error too.